A student writing a flashcard generator copies an Anthropic Java SDK example from Anthropic's docs onto a JDK older than 25. The compiler rejects `IO.println`, and there is no class around the code.

Those examples are written as JDK 25 compact source files, a style with a bare `void main()` entry point and `IO.println()` for output. The SDK itself supports Java 8 and later. Two edits make an example compile on an earlier JDK: change `IO.println(...)` to `System.out.println(...)`, and move the body into `public static void main(String[] args)` inside a class. With the imports kept above it:

```java
public class Flashcards {
    public static void main(String[] args) {
        AnthropicClient client = AnthropicOkHttpClient.fromEnv();
        MessageCreateParams params = MessageCreateParams.builder()
            .maxTokens(1024L)
            .addUserMessage("Hello, Claude")
            .model(Model.CLAUDE_OPUS_5_6)
            .build();
        Message message = client.messages().create(params);
        message.content().forEach(contentBlock ->
            contentBlock.text().ifPresent(textBlock -> System.out.println(textBlock.text())));
    }
}
```

The Claude API calls are untouched by the conversion.